**The default agent for a dispatched background session in Claude Code**

A dispatched background session in Claude Code has a default agent, and how the session was started determines that agent's initial permission mode. The same agent picks up tasks that no more specialized agent fits, with access to every tool available to subagents. When spawned as a subagent it takes its model from the subagent model order, since it defines none itself. This built-in catch-all is named `claude`.